**Q: Am I right that drawing on the shared page in a Zoom Cobrowse SDK session is switched on separately for the support agent and for the customer?**

Yes. The Zoom Cobrowse SDK calls these drawing tools annotations, and each role has its own flag in the settings object passed to `ZoomCobrowseSDK.init`. Setting `allowAgentAnnotation: true` lets the agent draw, and setting `allowCustomerAnnotation: true` lets the customer draw. You can enable the tools for the customer, the agent, or both. The get-started guide in the Zoom plugin (anthropics/knowledge-work-plugins) shows both turned on:

```javascript
const settings = {
  allowAgentAnnotation: true,      // Agent can draw
  allowCustomerAnnotation: true    // Customer can draw
};
```